The `organization_role` on a Claude Platform service account controls which OAuth scopes a Workload Identity Federation rule targeting that account may grant. A federation rule exchanges a workload's identity provider JWT for an access token that acts as the rule's target account. The role is either `developer` or `admin`. A rule whose `oauth_scope` is `org:admin` must target an `admin` account, and a `flagged_messages:read` rule has the same requirement.